# Spot the errors: a draft plan for onboarding an EFS customer (Amazon Bedrock, Python SDK)

A platform engineer drafted this plan for adding an end customer to Enterprise Frontier Safeguards (EFS) on Amazon Bedrock. It has four errors.

> 1. Create the user profile with just a `name`, and attest to eligibility later.
> 2. Continue as soon as the `uprof_` ID comes back.
> 3. Use the Bedrock project left over from a customer who cancelled.
> 4. Link them, typing the project ARN from memory of the format.

**Error 1.** The attestation that the customer is on Anthropic's eligibility list travels with creation. `client.beta.user_profiles.create` takes `name`, a `policy_attestations` entry containing `"type": "list"` and the `eligibility_list_id`, and `betas=["platform-efs-attestation-2026-11-05"]`.

**Error 2.** Anthropic must approve the profile first. Call `client.user_profiles.retrieve(profile_id)` and look in `profile.programs` for `programs.efs.status` set to `active` (`Programs.Efs.Status` in C# and Go).

**Error 3.** Projects and profiles are never reused across end customers. Run `aws bedrock create-project --name example-co --data-retention mode=aws_review --region us-east-1` and keep the project ID and ARN it returns.

**Error 4.** `workspace_arn` has to be the ARN exactly as AWS returned it. The corrected link, sent with an Organization Admin credential and a fresh project application token from AWS, looks like this:

```python
import os
import anthropic

client = anthropic.Anthropic()
profile_id = "uprof_011CZkZCu8hGbp5mYRQgUmz9"

link = client.post(
    f"/v1/user_profiles/{profile_id}/providers/aws/bedrock_workspaces",
    cast_to=object,
    body={
        "workspace_arn": "arn:aws:bedrock:us-east-1:123456789012:project/proj_abc123def456",
        "application_token": os.environ["APPLICATION_TOKEN"],
    },
    options={
        "headers": {"anthropic-beta": "user-profiles-bedrock-workspaces-2026-10-21"},
    },
)
print(link)
```

Success shows as an ID starting with `bewo_`.